Someone who wants Claude to work with Turquoise Health's healthcare pricing data can connect that data through a plugin in the Claude Marketplace on claude.com. The data is proprietary to Turquoise Health, and the connection exists so that it can be queried and explored from Claude. In the marketplace the plugin appears under the name Turquoise, with an "Add to Claude" link on its page.